**Study path for a developer new to commerce agents on Claude**

**Step 1: Get the code.** Claude for commerce lives at github.com/anthropics/commerce-agents, together with setup instructions and safety documentation. It suits a developer who wants a shopping assistant for customers and an assistant for store operators. The blueprint is open source and meant for forking and adapting; it is not a hosted service, and it is not a supported product.

**Step 2: Read the rationale.** The engineering post "A guide to the anatomy of effective commerce agents" explains how the agents are built and why. Its topics include a single agent with skills, UI components as tools, safety enforced by the harness, prompt caching, memory and evals.

**Step 3: Try the shopping agent in the retail storefront.** Retail uses the built-in components for search, comparison, plans, cart, checkout and memory. Describe a need and watch it become a shortlist and a recommendation. Ask for a coordinated set of items for a trip, an event or a room, fitted to a budget. Products, comparisons, plans, order status and the cart appear as UI components in the conversation. Ask the agent to remember something, and check that a later session applies it.

**Step 4: Compare the other storefronts.**

- Travel brings date-bound inventory and an itinerary component.
- Telecom brings account context, a plan matrix and server-authored fee disclosures.
- Entertainment brings timed holds, waitlists, transfers, a venue map and all-in fee disclosures.

Every example runs on fictional data.